Every release, a QA engineer named Sofia opens her team's interactive Model Context Protocol (MCP) widget in several chat clients by hand and logs the differences in a spreadsheet. She would like to know whether official checking tools are on the way.

Her widget is an MCP App, and the clients that run it are hosts. The MCP Apps Working Group charter, in its initial version of 2026-05-21, lists conformance and cross-host interoperability as a workstream. It covers an official validator, public platform tests, and compatibility reporting, and its champion is Ido Salomon (@idosal). The status is In Progress with no target date, so Sofia should check progress before retiring her spreadsheet. The group tracks its live work in the issues and pull requests of the modelcontextprotocol/ext-apps GitHub repository.